While editing her nonprofit's company-wide Claude Code rules, Grace mistyped one permission rule out of thirty. She worries that the typo has thrown out everything else.

When managed settings (the policy an organization deploys) fail schema validation, Claude Code works in two stages. This holds for a managed settings file, an MDM profile, a registry value, and a server-managed payload alike. It begins by skipping every individual entry it can repair, such as Grace's single invalid permission rule, and it warns about each. After that, any value that still fails validation is dropped. The exception is a value belonging to a key that fails closed, meaning a key that falls back to restrictive behavior instead of being dropped.

Grace runs `claude doctor`, which gives the source and field of each invalid entry, and corrects the rule.